Two details in the network log of the claude-quickstarts OpenShell demo for Claude Managed Agents are easy to misread. Ten seconds after every sandbox start, `DENIED api.anthropic.com:443 [reason:L7 tunnel closed ... because policy changed ...]` shows up, and it reflects the settings reload, not a rejected request. URLs beginning `http://` only signal that NVIDIA OpenShell decrypted the request; TLS still protects the connection to Anthropic. The line prefix tells the level of each decision. A verdict on a single request within an allowed connection starts with `HTTP:`, and a verdict on the connection's program, host, and port starts with `NET:OPEN`.